The worker's cloud credentials and the cloud metadata server are two things that tool calls should be unable to reach in a self-hosted Claude Managed Agents (beta) deployment. This holds on every cloud platform through which you use Managed Agents. The cloud credentials are what the worker authenticates with there, in place of the environment service key. Run tool calls in a location that has access to neither.